**Trying the idea from a terminal first**

Before writing a scheduler for a theatre's rehearsal-notes assistant, a developer wants to refresh a paused conversation by hand. The last streamed request body is saved as `last_request.json`.

A keep-alive request renews Claude's 5-minute prompt cache without producing output. In cURL:

```bash
jq '.max_tokens = 0 | del(.stream)' last_request.json | \
  curl https://api.anthropic.com/v1/messages \
    -H "x-api-key: $ANTHROPIC_API_KEY" \
    -H "anthropic-version: 2026-10-21" \
    -H "content-type: application/json" \
    --data-binary @-
```

The `jq` filter sets `max_tokens` to 0 and deletes `stream`, because a `max_tokens: 0` request cannot stream. The prefix must stay byte-identical. The command must also carry the original request's headers, so any `anthropic-beta` header needs its own `-H` line, or beta-gated fields are rejected. It should run within 4 minutes of the previous request's start.